# How to Probe a Zoom Video SDK App Before Deep Debugging

These steps follow the Video SDK preflight runbook in the partner-built Zoom plugin of Anthropic's `knowledge-work-plugins` repository.

**Step 1: Call the token endpoint and the app page.** The runbook supplies two commands, with `$VIDEO_SDK_BASE_URL` standing for the app's base address.

```bash
# 1) Verify signature/token endpoint responds
curl -sS -i "$VIDEO_SDK_BASE_URL/api/signature"

# 2) Verify app page is reachable
curl -sS -i "$VIDEO_SDK_BASE_URL"
```

The token endpoint should answer with JSON, and the app route should answer with HTML.

**Step 2: Inspect the token.** The signature endpoint should return a valid JWT (JSON Web Token) payload. The runbook says that this JWT must be generated server-side. Validate five claims in it: `app_key`, `role_type`, `tpc`, `iat` and `exp`. The `tpc` claim holds the topic, and it has to match the topic that clients join with.

**Step 3: Check the delivery method.** The SDK global is not the same under npm and CDN delivery, which the runbook notes as `ZoomVideo` versus `WebVideoSDK.default`. If the app uses a CDN or module setup, guard against SDK-load race conditions.

**Step 4: Join with two users.** Confirm that the join succeeds for both of them on the same `topic`.

**Step 5: Start the media.** The calls that start audio and video should return success.

**Step 6: Read the browser logs.** They should show no mixed-content or CORS blocking.

The valid JWT payload, the two-user join, the successful start calls and the clean logs are the runbook's four quick probes.